**`max_retries` (Anthropic Python SDK)**

`max_retries` sets how many times the Anthropic Python SDK retries a failed Claude API request. Its default is 2, and 0 disables retries. Passing it to the `Anthropic` constructor sets the value for all requests from that client. Passing it to `with_options()` sets it per request.

```python
from anthropic import Anthropic

client = Anthropic(max_retries=0)  # default is 2

client.with_options(max_retries=5).messages.create(
    max_tokens=1024,
    messages=[{"role": "user", "content": "Hello, Claude"}],
    model="claude-opus-5-6",
)
```